**Clearing a project folder versus a drive root through `cmd` in Claude Code**

Emptying `dist` inside your project with `cmd /c del /q dist\*` passes Claude Code's check on `cmd` deletions, while `cmd /c del /q C:\*` is denied without a prompt in every permission mode. Both targets end in an asterisk, but they resolve to different folders: `dist` is an ordinary project directory and `C:\` is a drive root, one of the system paths. The check runs by default with the PowerShell tool enabled on v2.1.283 or later, and it reads a trailing wildcard as the folder that the wildcard would empty.